**The `Forecast` and `Period` models in the Python MCP weather server**

`Forecast` is the Pydantic model that describes the result of the `get_forecast` tool in the Model Context Protocol (MCP) weather server tutorial, written for the Python MCP SDK 2.4.0 or higher. It holds a float `latitude`, a float `longitude` and `periods`, a list of `Period` objects ordered soonest first. A `Period` has six fields, and `temperature` is the only integer among them.

```python
class Period(BaseModel):
    """One period of a forecast."""

    name: str = Field(description="Label for the period, e.g. Tonight or Tuesday")
    temperature: int = Field(description="Forecast temperature")
    temperature_unit: str = Field(description="Unit of the temperature, F or C")
    wind_speed: str = Field(description="Wind speed, e.g. 10 to 15 mph")
    wind_direction: str = Field(description="Wind direction as a compass point")
    detailed_forecast: str = Field(description="Prose description of the period")
```